`wait_for_background_agents` is an option that version 0.2.194 of the Claude Agent SDK for Python added. With it enabled, `receive_response()` does not stop reading at a `ResultMessage` if background sub-agents are still running. It keeps reading and yields each sub-agent's results as that sub-agent finishes. The 0.2.194 release notes warned that without the option, background work started by Claude could be silently lost when the application called `disconnect()`.